**Untagged replies in Claude Tag work best in a focused channel**

Untagged replies in Claude Tag are responses that Claude posts in a channel without being @-mentioned. What makes them useful is a focused channel, meaning one devoted to a single job. In such a channel Claude can tell which messages are its work and which it should leave alone, so the replies it chooses to send match the job the channel exists for.